# Decision guide: who handles your Claude plan refund

Where a refund request for a paid Claude plan goes depends on how you bought the plan and whether you can still log in. Work through these questions in order.

**Did you pay on Claude for iOS?** Then the subscription was purchased through the Apple App Store, and Apple processed the payment. Apple alone can review the request and issue the refund, which it grants at its own discretion. The Claude Support team has no access to App Store charges and can't refund them.

**Did you pay on Claude for Android, and is the subscription still active?** Contact the Claude Support team. The team has to check your eligibility before it can assist with a refund, so include any relevant details in your first message.

**Did you pay on Claude for Android for a subscription that is now inactive?** This request also goes to the Claude Support team, which needs an identifier to review the charge and your eligibility. Send either the email address associated with your Google Play account or your GPA order number. That number appears on your Google Play receipt in the format GPA.xxxx-xxxx-xxxx-xxxxx.

**Are you locked out of the account that was charged?** One example is losing access to the email account you signed up with. Write to the Claude Support team from a different email address and cc the address tied to the account you can't reach. Then write back to cancel the paid plan and request the refund so the team can assist.